Before a panel of binder designs is read, its files should be compared with what actually ran. A 5-minute prompt, pasted once Claude says it has finished, asks it to re-open `designs.csv` (the design table), `report.md` and `dossier.md` (the validation dossier). Claude is asked to confirm that every design's model file exists and holds the sequence in its row, to list numbers in `report.md` or `dossier.md` that were not computed in the session, and to list gaps in the dossier's "not checked" section. It must also name the three designs it is least sure about and explain why. The Binder Gauntlet guide in anthropics/life-sciences calls this the self-check, Route A step 5.